**Checklist says streaming: done, prompt caching: done. Our Claude API app still drags, so I can cross those two off and hunt elsewhere, right?**

Cross them off only after the code or logs show them working. A feature that was set up isn't necessarily taking effect. For prompt caching, look for cache reads above zero. If you see none, check whether a cache breakpoint is set and whether anything edits, trims or reorders earlier messages, `system` or `tools` between calls.

Once both are confirmed, list the other changes that fit your workload, and put any paid lever last, marked as costing more. The remaining directions include fewer calls, fewer output tokens, faster output and less time spent outside the model.